**My plan is to upload documents to Claude from PHP first, then adjust each file's lifetime once the user picks a retention option on the next screen. Will that work?**

It won't, because a Claude Files API file's expiry is locked in at upload. In the Anthropic PHP SDK (0.43.0 or later, no beta header), you set it with the `expiresInSeconds` argument of `$client->files->upload()`, and it cannot be changed afterward, whether to shorten or to extend it. Reorder your screens so that the user's choice is known before the upload call:

```php
use Anthropic\Core\FileParam;

$file = $client->files->upload(
    file: FileParam::fromString($content, 'draft.txt', contentType: 'text/plain'),
    expiresInSeconds: $chosenSeconds,
);
```

`$chosenSeconds` has to be a whole number from 3,600 to 7,776,000. Expiry does not guarantee deletion.